During her first placement, a student teacher plans to project three math questions and needs something beside her that says what each student response means. The teacher guide from Anthropic's k12-check-for-understanding skill, a skill that builds short formative math checks, serves that purpose.

When the check is made as slides, the skill tells Claude to make the guide a Claude Doc, following Claude Docs' own instructions. The guide uses the sections of the skill's teacher template: each item word for word as it appears on its slide, the item's answer and interpretation table, and what to look for. Since the wording is identical, she can match the guide to the screen. One fallback applies: without Claude Docs functionality, Claude is told to write the guide as the teacher `.html` file instead.